# Following one pricing lookup from prompt to answer

A developer wants to know what a product costs and hands the job to `claude-opus-5-6` through the browser use tool on the Claude API. In Python, the opening request carries one toolset entry, with no `name`, and a prompt about a webpage:

```python
client = anthropic.Anthropic()

response = client.messages.create(
    model="claude-opus-5-6",
    max_tokens=2048,
    tools=[{"type": "browser_toolset_20260801"}],
    messages=[{"role": "user", "content": "Open example.com/docs and find the pricing page."}],
)
```

Other tools could share that `tools` array. The reply stops with `stop_reason: "tool_use"` and contains one or more member calls, meaning calls to individual tools in the toolset. Suppose they are `navigate` and `read_page`.

At this point nothing has happened in any browser. Claude only asks. The executor, which is the part of the application that drives the browser, performs both calls and reports back. Its `read_page` result is text with a bracketed reference after each element:

```text
link "Getting started" [ref_2]
link "Pricing" [ref_5]
```

Those references are usable as click targets, so a following `left_click` might carry this input:

```json
{ "target": { "type": "ref", "ref": "ref_5" } }
```

The click handler inspects `target["type"]`. The value `"ref"` tells it to act on the element named in `target["ref"]`, a reference that came from `read_page` or `find`. Any other target is a viewport coordinate given in `target["x"]` and `target["y"]`.

After each round, `claude-opus-5-6` reads what came back: page text, accessibility trees, screenshots and tab state. If the price is still out of view, it sends more member calls and the executor goes around again. Once it has enough, it writes text for the user and the loop ends. Everything the page supplied along the way counts as untrusted input.